**`user.interrupt` (Claude Managed Agents, beta)**

`user.interrupt` is the event that stops a Claude Managed Agents agent while it runs. To give the agent a new direction, follow it with a `user.message` event. One send call can carry both events, with the interrupt listed first, as this Python SDK example shows:

```python
client.beta.sessions.events.send(
    session.id,
    events=[
        {"type": "user.interrupt"},
        {
            "type": "user.message",
            "content": [
                {
                    "type": "text",
                    "text": "Instead, focus on fixing the bug in line 42.",
                },
            ],
        },
    ],
)
```